"You need access" is the message Claude may show to someone trying to open a chat that was shared with them by email invite. It is a cue to check which account is signed in. The page displays the current account, so the person can switch if needed. The correct way to open the chat is to click the link in the invite email and sign in with the email address the invite was sent to.